**The five interaction patterns of Common Room's account-research skill**

The Common Room plugin's `account-research` skill sorts each request into one of five interaction patterns. A full overview fetches the full property set and produces a briefing. A targeted question fetches only the relevant properties and gets an answer of 1–3 sentences, not a brief. With sparse or missing data, Claude says what Common Room has, going to Prospector (data on companies outside the workspace) when there is no record and to web search when data is limited. Combined reasoning fetches data and then reasons over it. The fifth pattern covers the buying committee.